**Migration review: two memory problems to catch before launch**

A team was moving its Claude Managed Agents (beta) self-hosted worker, written with the Python SDK, from continuous polling with `run()` to a webhook handler. Its sessions use memory stores. A pre-launch review raised two findings.

**Finding 1: the secret was dropped.** The draft called `handle_item()` with four arguments and no `work_secret`. The old code had never mentioned a secret, because a worker that polls with `run()` already holds it. A webhook handler claims each item itself, so it has to forward the item's per-session secret, which is what allows the worker to mount that session's memory stores. The corrected loop:

```python
async for work in client.beta.environments.work.poller(
    environment_id=environment_id,
    environment_key=environment_key,
    block_ms=None,
    reclaim_older_than_ms=2000,
    drain=True,
    auto_stop=False,
):
    await client.beta.environments.work.worker(workdir="/workspace").handle_item(
        work_id=work.id,
        environment_id=environment_id,
        session_id=work.data.id,
        environment_key=environment_key,
        work_secret=work.secret,
    )
```

TypeScript names the argument `workSecret` on `handleItem()`, and Go names it `WorkSecret` for `HandleItem()`.

**Finding 2: sessions were assumed to be isolated.** The draft followed Anthropic's sample handler, which runs every claimed item in one process and lets items from separate webhook deliveries run at the same time. Such sessions see the same filesystem, `/workspace` and `/mnt/memory` included. Two of the team's sessions attach the same memory store, which is the case where that sharing needs attention. The reviewers asked the team to decide how to isolate those sessions. One available pattern is sandbox per session, where a poller launches a fresh sandbox with a fresh filesystem for each claimed session.